Finding out whether an RBAC (role-based access control) Group has an empty list of roles can take a second try with the Anthropic Terraform provider. If role data is temporarily unavailable, the provider reports `null` in place of a list, and retrying is how to distinguish that outage from a list that is actually empty. This behavior applies to the `role_ids` attribute of the `anthropic_beta_rbac_group` resource.